# Code review: a tool loop that drops progress updates

This Python agent calls Claude Opus 5.5 through the Messages API with the beta display setting for progress updates, the notes Claude writes between tool calls. The request already passes `thinking={"type": "adaptive", "display": "updates"}` and `betas=["thinking-display-updates-2026-08-18"]` to `client.beta.messages.create`. The submitted response handling was:

```python
kept = []
for block in response.content:
    if block.type == "text":
        print(block.text)
    if block.type == "tool_use":
        kept.append(block)
messages.append({"role": "assistant", "content": kept})
```

**Comment 1: the updates are never shown.** An update is delivered as a separate thinking block, positioned just ahead of the tool call it describes. This loop ignores that type. Print `block.thinking` when it has text, `block.name` for tool calls and `block.text` for text.

**Comment 2: the history is filtered.** The assistant turn should be Claude's previous response in full, thinking blocks included. The user message carrying the `tool_result` follows it.

**Revised version**, where `tool_use_id` and `result` come from running the requested tool:

```python
for block in response.content:
    match block.type:
        case "thinking" if block.thinking:
            print(f"Update: {block.thinking}")
        case "tool_use":
            print(f"Tool call: {block.name}")
        case "text":
            print(block.text)

messages.append({"role": "assistant", "content": response.content})
messages.append({
    "role": "user",
    "content": [
        {"type": "tool_result", "tool_use_id": tool_use_id, "content": result}
    ],
})
```

Reading the blocks in order also gives the right display sequence, because each note prints before the name of the call it introduces.